# Decision guide: the CRM step of prospect-intake

Step 5 of the prospect-intake skill, part of Anthropic's Claude for Financial Advisors plugin, files three outputs in the firm's CRM (customer relationship management system): the Prospect Summary (A), the Analyst Handoff (B) and the What-to-Expect Memo (C). The skill's instructions to Claude branch on these questions.

**Did the advisor choose to upload the prospect's files in Step 1?** If so, Claude first looks for a CRM's tools. Where a CRM is connected, it searches for the prospect and confirms the match, and with two CRMs it also asks which is the book of record.

**Is more than one CRM connected?** Claude works in the one the advisor named as book of record.

**Is there a confirmed existing contact or opportunity?** If so, the plan is to attach A, B and C to it. Otherwise the plan is to create a new contact and attach the three outputs there.

**Can the CRM's tools attach files?** If they can't, the plan becomes a note on the contact or opportunity that names the three files and their saved location, leaving out all of B's line items.

**Can the tools create a contact?** If they can't, Claude's summary says so and the files are handed back.

**Has the advisor said yes?** Once the three outputs are ready, Claude shows one summary of what it is about to do and asks for a single confirmation covering the whole batch. It doesn't seek a separate approval for each document. Until the advisor explicitly agrees, nothing may be attached, created or modified, and that rule covers even an edit to one field on a contact that already exists. The skill's reason is that the prospect isn't yet a client.